**Isolating default-workspace spend in a Claude Console organization**

Reporting on only the default workspace needs no special case in the beta Usage and Cost Analytics API. The legacy Usage and Cost API marked that workspace with `workspace_id: null`, but the newer endpoints put a real `wrkspc_` ID on its rows, exactly as they do for the other workspaces of a Claude Console organization. To narrow usage or cost to it, list that ID in `workspace_ids[]`.